**Q: I'm new to this. I have a Python function that gets a token from Okta. How do I make the Anthropic client use it?**

Wrap it in `WorkloadIdentityCredentials`, the Anthropic Python SDK class for Workload Identity Federation, in which an Okta JWT is exchanged for a short-lived Anthropic access token. Here `fetch_okta_token` is your function, returning the Okta token as a string:

```python
import os
import anthropic
from anthropic import WorkloadIdentityCredentials

client = anthropic.Anthropic(
    credentials=WorkloadIdentityCredentials(
        identity_token_provider=fetch_okta_token,
        federation_rule_id=os.environ["ANTHROPIC_FEDERATION_RULE_ID"],
        organization_id=os.environ["ANTHROPIC_ORGANIZATION_ID"],
        service_account_id=os.environ["ANTHROPIC_SERVICE_ACCOUNT_ID"],
        workspace_id=os.environ.get("ANTHROPIC_WORKSPACE_ID"),
    ),
)

message = client.messages.create(
    model="claude-opus-5-6",
    max_tokens=1024,
    messages=[{"role": "user", "content": "Hello, Claude"}],
)
print(next(block.text for block in message.content if block.type == "text"))
```

Pass the function itself, without calling it. The other arguments identify your federation rule, organization, service account and workspace. After that, Claude API requests through `client.messages.create` look the same as usual.